**Briefing for IT and admins: Analytics Chat on Claude Enterprise**

Anthropic announced in the Claude changelog that Analytics Chat is generally available on the Claude Enterprise plan. The entry is titled "Analytics Chat is now generally available" and is filed under the Claude product, the IT and admins department and the Enterprise account type.

**What it is.** Analytics Chat lets a user ask Claude questions, in plain language, about how their organization uses Claude. It is offered as an alternative to clicking through dashboard tabs or exporting data.

**What it covers.** The changelog names five subjects for questions: adoption, spend, seats, connectors and skills. Its illustration shows Analytics Chat answering which groups are most active.

**What comes back.** A reply has two parts. One is a display of the data, which takes the form of a chart, a table or a stat card. The other is a short written summary that accompanies the display.

**Who has it.** The feature sits on the Analytics page in Claude and is on by default for the Enterprise plan. Access matches one existing view: a person who can see the All activity view under Analytics can also use Analytics Chat.